**Total beginner here. Do I need an account just to look at Claude Academy?**

Not for looking around. Claude Academy, the site at academy.claude.com for learning Claude and AI, lets anyone browse its courses and tutorials on the web without signing in. An account matters for two things: tracking your progress and earning completion badges. To get either of those, select Sign in and use your Claude account. In practice, you can browse the material first as an anonymous visitor, then sign in once you want your progress tracked or want to earn a badge.